A webinar producer ran several rehearsals, and each one left behind a written recap in Zoom. He asks a colleague to write a small script that clears them out, and the colleague needs to know which permission to request.

The Zoom Meeting group in the Zoom plugin's classic OAuth scope reference (`classic-scopes.md`, in the anthropics/knowledge-work-plugins repository) holds the answer. It has two scopes, meaning named permissions: `meeting_summary:write`, described as "View and manage your meeting summaries", and `meeting_summary:write:admin`, described as "View and manage all user meeting summaries". Each lists exactly one associated API, Delete a meeting or webinar summary.

If the recaps belong to the producer himself, the description of `meeting_summary:write` fits. If the script has to reach summaries across all users, the admin scope's description is the one that matches.